The self-hosted sandboxes quickstart for Claude Managed Agents (beta) starts a single `ant` CLI worker. That worker polls continuously and handles every session in one process. Its setup answers both questions that any worker deployment has to settle. The first is how the worker claims work: always-on, as in the quickstart, or webhook-triggered. The second is where each session runs: in process, as in the quickstart, or in a sandbox per session.